**Test plan: a Python tool loop that uses thinking on the Claude API**

Scope: a service in which Claude reasons before answering (thinking) while calling tools. The tests treat content blocks as Python dictionaries.

**Test 1: both block types survive a round trip.** Claude's reasoning arrives as `thinking` blocks and as `redacted_thinking` blocks, and later requests must carry both.

```python
def check_round_trip(received_content, resent_content):
    assert resent_content == received_content

def check_signatures(content):
    for block in content:
        if block["type"] == "thinking":
            assert block["signature"]
```

**Test 2: an empty summary passes.** A thinking block can hold a summary of the reasoning, and it carries a signature. A block with a signature and no text is valid, so the test confirms that it is resent like the others.

**Test 3: streamed messages keep signatures.** Run `check_signatures` on a message assembled from a stream. A failure suggests the `signature_delta` event was lost, which the SDK's message-building helper prevents.

**Test 4: tool-loop variations.** Returning blocks is only one part of thinking with tools. Add a case for each of three others: changes made partway through a turn, the tool choice setting, and the position in the loop where thinking shows up. For position, select blocks by `type`. Under adaptive thinking, Claude skips reasoning on requests it can answer directly, so no test should demand a thinking block in every response.

**Test 5: long sessions.** Thinking counts against the context window, so run a conversation of realistic length and log `usage.output_tokens_details.thinking_tokens` per response. Watch the prompt cache in the same run, since certain things invalidate it in requests that use thinking. Confirm that no thinking block has `cache_control`, which the API rejects. A breakpoint on a later block caches the thinking before it.